**`auth.issuers` when one server issues both kinds of token**

The `auth.issuers` entry of a self-hosted Claude Managed Agents deployment has `audiences` that matter when one authorization server both accepts workload authorization grants and issues the deployment's single sign-on tokens. In that arrangement the administrator gets those `audiences` and keeps them out of the tokens issued to agents. If an agent's token carried one, an MCP server could call the deployment's API.